A penetration tester notices that her automated ranking step stamps the top rating on a bug as soon as it sees what type it is. Anthropic's guide "Using LLMs to secure source code", written for work with Claude Opus, advises having the model write out its answer to each severity question, such as reachability, preconditions and authentication, before assigning a severity. Going through the evidence first keeps it from anchoring on the bug class ("SQL injection, so critical") and inflating the severity to match.

The guide offers starting thresholds based on preconditions, the things that must be in place for a bug to trigger. Zero preconditions with unauthenticated remote access is critical or high. One or two preconditions, or an authenticated path, is medium. Three or more, or local-only, is low. She should adjust these thresholds to her system.